Developers debugging a Zoom Video SDK app written in React Native may face failed joins, unreliable event callbacks, helper method errors, broken platform builds, Windows deep-path build failures, a module that Metro cannot resolve, or an undetected Android SDK. Checks and fixes for each of these are collected in one file, `partner-built/zoom-plugin/skills/video-sdk/react-native/troubleshooting/common-issues.md`. That file is the "Common Issues" guide in the video-sdk skill of the Zoom plugin for Claude, kept in the anthropics/knowledge-work-plugins repository on GitHub.